Planning next sprint, an engineer at a tide-forecasting service lists "browser sign-in for the console" as a task and estimates it as a fresh identity provider project. The team's self-hosted Claude Managed Agents server already supports terminal login, where developers run `cma-server-admin login` and use the `ant` CLI under their own identity.

The estimate can drop one item. The console on the self-hosted server signs people in through the application that was registered for the terminal login: the native ("public") application with no client secret, listed in the issuer entry as `login_client_id`. No second application is needed.

The task itself stays on the board, though. A working terminal login does not complete the console's setup; the console's sign-in setup is a separate step that the administrator still has to finish. This console is the one on the team's own server, distinct from the Claude Console at `platform.claude.com`.